IBISWorld's plugin for Claude opens up several kinds of industry data. Its Claude marketplace listing names revenue and employment statistics, financial ratios, risk scores, cost structures and trade data. Alongside these numerical categories, the plugin also provides analyst-written insights, and the listing closes its list with "other industry statistics", so the named categories are not the complete set.